# Questions about `MyBrowser`, the example browser driver

`MyBrowser` is the sample driver that Anthropic uses to teach the beta browser toolset in its Python and TypeScript SDKs. A driver is a subclass of `BetaAbstractBrowserToolset20260801` that operates the browser for Claude.

**Which actions does it support?**
Three members: `navigate`, `screenshot` and `left_click`. It also defines `_browser_state` (`browserState` in TypeScript).

**Can my driver leave out the state report?**
No. Members are overridden according to what your browser supports, but every driver needs the state report.

**Where do I import `backend` from?**
Nowhere. The name `backend` is a stand-in for a wrapper that you write around a browser automation library, for example Playwright.

**Is the URL policy that comes with it a recommended setting?**
It is only an example.

**How is the example run?**
The full example uses the tool runner with early start, which lets a call begin while Claude's response is still streaming. The same class also works in a loop that you write yourself.

**How do I open and close it in my own loop?**
Python uses a `with` block:

```python
with MyBrowser(backend, url_policy=url_policy) as browser:
    ...  # the loop
```

TypeScript constructs the driver and closes it in `finally`:

```typescript
const browser = new MyBrowser(backend, { urlPolicy });
try {
  // the loop
} finally {
  await browser.close();
}
```

A call made after `close` raises `ToolsetUsageError`, so keep the whole loop inside these blocks.

**What goes in `tools` when there is no tool runner?**
The languages differ. Python hands the instance straight to `client.beta.messages.create` as `tools=[browser]`. TypeScript sends `tools: [browser.toJSON()]`.